**Same documents, same prompts, but token counts jumped after we moved from an older Claude model to Claude Opus 4.7. Bug on our side?**

Probably not. Claude Opus 4.7 introduced the current tokenizer, the component that splits text into tokens, and it packs fewer words into each million tokens. On models before Claude Opus 4.7, 1M tokens held about 750k words. On the current tokenizer, 1M tokens holds roughly 555k words, or about 2.5M Unicode characters.

Identical text therefore costs more tokens. By those rough ratios, a 300,000-word corpus that took about 400k tokens on an earlier model takes about 540k on Claude Opus 4.7. That still fits in the model's 1M-token context window, but estimates built on the 750k figure should be redone with 555k.